**Q: Token accounting question. With auto-resume in the Anthropic Python SDK, is `usage` the last request only, or everything?**

Normally it is everything. `BetaAutoResumeMiddleware` may send several requests to finish a turn that stopped early, and the `usage` you get back is the total of the turn, so you don't have to add up the requests yourself.

There is one exception. If more than one model served the turn, `usage` covers only the last model. In that case read `usage.iterations`, which covers all of the models that took part. A tracker that looks only at `usage` would undercount such a turn, so check `usage.iterations` if your turns can be served by more than one model.